MuleSoft appears in the Claude marketplace as a plugin, and its listing page includes an "Add to Claude" option. The tagline shown under the MuleSoft name is "Govern, manage, and observe your entire Agent ecosystem." The plugin is presented as the MuleSoft MCP server, where MCP stands for Model Context Protocol. Its listing says the server helps an organization scan, discover, govern and manage its APIs, agents, MCP servers and large language models (LLMs).